Infor M3 changes part of the `### ERP scope` section that the Claude for Manufacturing plugin writes into a plant profile. The lines that differ for an M3 plant are Calls, Company / division (whose values come from the signed-in user), Facilities and Warehouses, Cost fields, Operation time unit, and Source of truth. In the sample, Company / division reads `400 / AAA (from the signed-in user)`.